**Q: To turn on tool search, do I upload my catalog somewhere and drop those tools from the request?**

No, the definitions stay in the request. Enabling the Claude API's tool search tool (Claude 4.5 and later models) takes three things. Add a search tool entry to `tools`, supply every tool definition in that same array, and put `defer_loading: true` on each tool that shouldn't load up front. Deferred tools are still sent in full, since the flag governs what enters the context window. Here is a `tools` array in JSON:

```json
[
  {"type": "tool_search_tool_bm25_20251119", "name": "tool_search_tool_bm25"},
  {
    "name": "search_files",
    "description": "Search through files in the workspace",
    "input_schema": {
      "type": "object",
      "properties": {"query": {"type": "string"}},
      "required": ["query"]
    },
    "defer_loading": true
  }
]
```